**How exactly does the Claude API decide where the breakpoint goes when I let it choose?**

With automatic prompt caching, enabled by a `cache_control` field at the top level of the request, the breakpoint goes on the last cacheable block. As turns are appended, it advances with the conversation.

Should the final block be an ineligible target, the system walks backward to the nearest block that is eligible and uses that one. When no eligible block exists, automatic caching is skipped for the request. The fallback is silent, so confirm the result in the response's `usage` object: `cache_creation_input_tokens` counts tokens written to the cache, and `cache_read_input_tokens` counts tokens served from it.